Sorting by last-modified time seemed like a neat way to build a "recently changed approvals" panel. A Java developer on a travel-itinerary product ordered customers by that timestamp, yet an agency whose approval had just changed stayed far down the list.

The product offers Enterprise Frontier Safeguards (EFS) through Claude Platform, and an EFS status change doesn't always update the user profile's timestamp. That field is `updatedAt` in Java and PHP, `UpdatedAt` in C# and Go, and `updated_at` otherwise. An old timestamp can sit beside a new status, so it can't show which customers to check again.

The current status is in `programs.efs`, read with `GET /v1/user_profiles/{id}`. For the panel, the developer can compare each retrieved value with the one stored earlier. A `user_profile.program_status_updated` webhook event signals that a status might have changed, and a scheduled check covers the changes that send no event.